**Q: Supermetrics plugin for Claude: what reporting and monitoring does it offer?**

The Claude marketplace listing for Supermetrics Ads & Marketing Analytics offers four kinds of checking: weekly reports, daily checks, audits and alerts. They cover ROAS (return on ad spend), search terms, wasted spend, budget pacing and ad fatigue. Budget pacing means tracking spend against budget, and ad fatigue refers to ads whose creative needs a refresh. Beyond monitoring, the listing names agency client reports, dashboards and campaign management. It also states that analysis is read-only and that changes need your OK.